The built-in adapter of Claude Platform's hillclimb eval reporting, called through `adapter.load()`, accepts loose on-disk input. In `results.jsonl` it recognizes a case id under any of three keys: `prompt_id`, `id` or `case_id`. When `_state.json` has no `metrics`, it infers them from the union of the `grade` keys. The hillclimb v2 schema is a description of what this adapter produces for the renderer, and it does not set requirements on the files the adapter reads.